`cargo add anthropic --features bedrock` installs the Anthropic Rust SDK with its Amazon Bedrock support switched on. The setup for calling Claude on Bedrock has a second command, which adds `tokio` with two features:

```bash
cargo add anthropic --features bedrock
cargo add tokio --features macros,rt-multi-thread
```

One more step applies to Claude models numbered 4.6 or lower on the `bedrock-runtime` endpoint. The Rust SDK has no release from before API version `2026-10-21`, so the client's `anthropic-version` header is set to `bedrock-2023-05-31` for those models.